**The transcript as source of truth: why preserved-thinking fixes add at the tail**

On Claude models with preserved thinking (Claude Fable 5.2, Claude Mythos 5.2, Claude Fable 5.1, Claude Mythos 5.1, Opus 5.5+, Sonnet 5.5+ and Claude Haiku 5.5), the `signature` on each `thinking` block records the `system` prompt, the `tools` and every message that came before it. The Claude API recomputes that record when the transcript is sent back. An edit to an earlier turn invalidates every thinking block after it.

Such edits come in two kinds. Accidental ones, such as a lossy round trip through an app's own message types, are removed outright. Deliberate ones carry information that the model needs, so they are converted to append-only forms, the shapes that Anthropic's own agent products use. All of those forms follow one rule: the transcript is the source of truth, and whatever the model must learn later goes at the tail, never into the head.

A working directory that changes mid-session shows the rule. The stored system prompt is resent byte for byte, and the change is appended as a new message:

```json
{"role": "system", "content": "Primary working directory: /repo/worktrees/x (was /repo)"}
```

A plain mid-conversation `role: "system"` message needs no beta on Claude Fable 5.2.

Finding the edits is the job of the script `prefix_diff.py`, run on a conversation's first-break pair (the two requests between which the history first stopped matching). It prints one attribution line per edit, for example `system[0] changed at char 78` or `messages[2] (user) content[1] (text) removed`, and each line leads to a single site in the harness code. A harness that grew over time usually makes several edits on the same request. When it does, the work is divided by attribution line rather than by break pattern, and each line is judged accidental or deliberate separately.